OpusClip, a video-clipping plugin in the Claude marketplace, has six social publishing tools. One concerns accounts: `opusclip_list_social_accounts`. Two concern social copy: `opusclip_create_social_copy_job` and `opusclip_get_social_copy_job`. The remaining three are `opusclip_create_post_task`, `opusclip_schedule_publish` and `opusclip_unschedule_publish`. OpusClip's listing says that clips go to the user's connected social accounts.